Nearly 12 points of solve rate arrived for an added $0.49 USD per attempt, as a model moved from 74.8% at $0.35 USD to 86.6% at $0.84 USD on Anthropic's internal agentic-coding benchmark. Spending beyond that returned less, with 88.4% at $1.38 USD and 91.1% at $4.11 USD. These four points are the `low`, `medium`, `high` and `xhigh` effort levels of Claude Opus 5.5 running without an advisor, and `medium` is that model's default.